Priya leads engineering at a twelve-person logistics startup where everyone codes on a personal laptop. She has been emailing a configuration file to each developer and asking them to copy it into place for Claude Code, and half the team forgets.

Server-managed settings in Claude Code replace that routine. They let an organization configure Claude Code centrally, with settings delivered from Anthropic's servers, so no device management infrastructure is required. An Owner on a Claude for Teams or Claude for Enterprise plan defines the configuration once in the claude.ai console. Claude Code clients then fetch it automatically, on two conditions: the user authenticates with an eligible credential, and the platform is one where server-managed delivery is supported. Priya should check her team's credentials and platforms against the platform availability list before she stops sending the file.